A team that has outgrown its rate limits on Claude Models on Google Cloud (Anthropic managed) should gather five things: the models affected, peak tokens per minute, a description of the project and why it needs more, expected monthly spend in whole US dollars, and a single email address for the reply. The numbers can be approximate, but nothing can be left blank. These details go into the form behind **Request higher limits** on the Claude Console's **Rate limits** page, which is submitted with **Send request**.